Environment variables in Claude Managed Agents vaults keep the real key away from the agent. The sandbox holds only a placeholder. Anthropic explains that the actual key is attached at the network boundary, and only on requests to domains the developer allows, so it goes only where it has been approved.